# Worked example: an MCPB entry for an image-processing server

A developer has built a Model Context Protocol (MCP) server and packaged it as an MCPB artifact named `image-processor.mcpb`. She wants it in the MCP Registry, which is currently in preview.

She first attaches the file to a GitHub release. A GitLab release would also work, since those two are the hosts that the registry currently supports for MCPB artifacts. The download URL of the file becomes the package `identifier`.

Next she computes the SHA-256 hash of the artifact, because MCPB metadata must carry it in a `fileSha256` property:

```bash
openssl dgst -sha256 image-processor.mcpb
```

The entry in the `packages` array of her `server.json` then reads:

```json
{
  "registryType": "mcpb",
  "identifier": "https://github.com/username/image-processor-mcp/releases/download/v1.0.0/image-processor.mcpb",
  "fileSha256": "fe333e598595000ae021bd27117db32ec69af6987f507ba7a63c90638ff633ce",
  "transport": {
    "type": "stdio"
  }
}
```

Verification requires the URL to contain the string "mcp", which may come from the `.mcpb` file extension or from the repository name. Her URL meets the rule in both ways: the file ends in `.mcpb` and the repository is `image-processor-mcp`. One of them would be enough.

She copies the hash with care. The MCP Registry does not validate `fileSha256`, so it will not catch a typo in the value. MCP clients do check the hash before installation to ensure file integrity, and downstream registries may run validation of their own.